An operations manager whose firm reports on Addepar and holds client assets at Schwab is working out which of the two would feed the investment figures in a meeting prep document.

The Miller demo, the fictional sample of `/pre-meeting` output in Anthropic's Claude for Financial Advisors plugin, describes the sources for its Portfolio Review section. On a real client, performance, drift (the gap between target and actual allocation) and flows are pulled from the portfolio platform, named as Orion Connect, Addepar or Envestnet/Tamarac. Holdings, balances and flows can also come from the custodian, named as Schwab.

At this firm, Addepar would therefore supply performance and drift, while Schwab could supply holdings and balances. Flows appear on both lists, so they could come from either system.